"Review is off, so nothing sits on Anthropic's side," reads a comment in the repository of a gym chain's class-scheduling system. The system sends bulk jobs through the Batch API and runs an internal agent on Claude Managed Agents, and the comment is wrong about both.

Turning off Anthropic Human Review, the step where a small Anthropic team can review what automated safety monitoring finds, doesn't end all storage. Anthropic stores Batch API batches whether review is on or off. That holds even in workspaces using Enterprise Frontier Safeguards (EFS), the Claude Platform option for bringing your own storage and doing your own review.

Agent sessions are the second case. Anthropic stores each Claude Managed Agents session's data, including its prompts and responses, and EFS doesn't cover that data. The developer rewrites the comment to list batches and session data as stored by Anthropic.